Priya manages desktop software for a logistics firm. One analyst runs a long clean-up job every week and complains that she clicks "approve" dozens of times while Claude edits spreadsheets and pulls data from connectors. She asks whether Claude can simply get on with it.

Claude Desktop on 3P has a permission mode for this, called **Skip all approvals** and also known as bypass permissions mode. In Claude Desktop 20.3155.0 or later, an administrator like Priya can let users run tasks in it. Claude then uses connectors, edits files, runs shell commands, and opens web pages in a task without asking the user.

Priya has to weigh the cost first. No safety classifier reviews what Claude does in this mode, and that can put her organization's data at risk. The mode stays off until she sets the managed-configuration key `skipApprovalsEnabled` to `true`.